**Response of Test a Telemetry Destination (Claude API)**

Test a Telemetry Destination, which sends a test span to an organization's OpenTelemetry destination, responds with status 200 whether or not the destination itself answered with a 2xx status. The outcome is carried in the response's `result`. Its type is either `success` or `failure`, and in the `failure` case the reason is given in `error`.

```
POST /v1/organizations/telemetry_destinations/{destination_id}/test
```